A key's scope, for personal and service account Developer API keys on Claude Platform, is either one workspace or the organization. With one-workspace scope, the key works in that workspace and nowhere else. With organization scope, the key works in several workspaces, and for that reason each Claude API request has to name the workspace it is meant for. The request does so in the `anthropic-workspace-id` header, which is left out of Admin API requests because they refuse it.